No configuration step stands between a claude.ai user and Anthropic's document packages; they switch on when the user creates a document. Bringing in a package you wrote is more involved. Code execution has to be turned on, the account needs a Pro, Max, Ultra, Team or Enterprise plan, and the files arrive as a zip upload. The zero-setup group is the pre-built Agent Skills, and the group with conditions is custom Skills.